A developer building a release assistant gave it a separate operation for every pull request step: `create_pr`, `review_pr`, and `merge_pr`. More steps are planned, and the list is turning into a row of near-duplicates.

In Claude Managed Agents (beta), these are custom tools, operations that you define and your application runs. The recommended design is to consolidate related operations into fewer tools. The three pull request actions become a single tool with an `action` parameter that says which one to perform. Its `input_schema` could look like this:

```json
{
  "type": "object",
  "properties": {
    "action": {"type": "string", "description": "One of create, review, or merge"}
  },
  "required": ["action"]
}
```

Fewer, more capable tools reduce ambiguity when Claude selects one, and they make the overall set easier for Claude to navigate. The developer's code reads `action` and runs the matching step.